An operations manager is creating a login for an automated helper that will mark deployments on Grafana dashboards and quiet alarms during maintenance. He wonders how much access it needs. The grafana-api skill's reference in `anthropics/claude-tag-plugins` describes three Grafana service account roles. `Viewer` can read dashboards and run datasource queries. `Editor` can create and edit dashboards, annotations and silences. `Admin` covers users, datasources and service accounts.

Since the helper writes annotations and silences, `Editor` is the role that matches; a helper that only read dashboards and ran queries would fit `Viewer`. The org role is not the whole picture, because folder-level permissions can grant more or less than the org role on specific folders. A folder's permissions are viewed and set with `GET/POST /api/folders/{uid}/permissions`.